**Where do I set up thinking on the Claude API, and can I use one setting for every model?**

Thinking, the reasoning that Claude does before it answers, is configured through the `thinking` field. Don't assume that one setting carries over unchanged, because what a given `thinking` value does depends on the model that receives it. If your app switches between supported models such as Claude Opus 5.5, Claude Sonnet 4.6 and Claude Haiku 5.5, check the behavior of your chosen value for each one in the Thinking configuration reference: https://platform.claude.com/docs/en/build-with-claude/thinking/reference/configuration. The billing rule is simpler: thinking has no separate price, and the tokens that Claude uses to think are billed as output tokens.